Ben, a graduate student on Claude's Pro plan, tried a citation service by entering its server URL in Claude last semester. He has stopped using the service and wants it gone from his account altogether.

What he added is a custom connector, a remote MCP (Model Context Protocol) server connected by URL. On Free, Pro, Max, and Ultra plans, a person removes a custom connector from their own account:

1. Go to the connectors page at `https://claude.ai/customize/connectors/yours`.
2. Select the connector, then open its three-dot menu.
3. Select **Remove**, then confirm.

These steps cover those four plans. Team and Enterprise plans work differently: an Owner removes the organization's connector in **Organization settings > Connectors**, which removes it for everyone, and on Enterprise a member whose custom role includes managing the organization's libraries can do so too.